# Troubleshooting: Claude API requests that are slow before any output appears

Four different causes can delay the start of a Claude API response, and each has its own fix.

**Symptom: every call rereads the same long prompt.** Turn on prompt caching, which reuses a prompt prefix across calls, and put static content first. The cache breakpoint marks the end of the cached portion, and anything dynamic above it makes the read cold. After caching, trim or defer input that the task doesn't use. A short prompt may show no visible gain in seconds even when caching saves a lot of money.

**Symptom: only the first request after a quiet spell is slow.** The prompt-caching levers for this are pre-warming the cache, choosing a longer cache duration and sending keep-alives. Each of the three is billed. Skip them if traffic is steady or the prefix is short, because those workloads gain nothing.

**Symptom: a long conversation keeps growing and is uploaded again on every call.** Add message threads on top of caching. They are the wrong tool for one-call tasks, for code that rewrites conversation history, and for workloads that need context editing or compaction.

**Symptom: users watch an empty screen until the first text arrives.** Stream the response, use the thinking display, show a status line, play a spoken holding phrase, or have no thinking up front. These options change how long the wait feels more than how long it is. A thinking display setting can itself delay the first text, so time that moment specifically.

**Confirming a fix.** Time the current setup beside the changed one in the same run, on the same tasks and from the same client, since latency varies with traffic load and time of day. Count the change as a win only after the project's eval shows that quality held.